At 3 a.m. a bakery franchise's scheduled job on Claude Fable 5 should have refreshed draft menus for forty stores. On one long run it stopped at "Shall I continue with the remaining stores?", and the question sat unread until morning. Such early stops are rare, but in an unattended pipeline a question blocks the work.

A system reminder tells the model what situation it is in. The suggested text begins:

```text
You are operating autonomously. The user is not watching in real time and cannot answer questions mid-task, so asking "Want me to…?" or "Shall I…?" will block the work. For reversible actions that follow from the original request, proceed without asking.
```

The permission in the third sentence has two limits: the action is reversible, and it follows from the original request. Updating editable drafts meets both. Permanently deleting a store's menu history is not reversible, so the reminder does not cover it.